Kenji handles recruiting for an engineering group. He has been asking Claude for help with interview scheduling notes off to the side, away from the hiring channel, because he doesn't want to add noise. When he takes a week off, nobody knows what was in progress, and a colleague starts over.

Claude Tag lets people work with Claude in a team's channels and threads, and the recommended habit is to keep each piece of work in the channel it belongs to. There, colleagues can see it, correct it, and continue it. What Claude learns in that channel also helps everyone in it. Kenji should tag Claude in the hiring channel for hiring work, so that a teammate who spots a wrong detail can fix it and whoever covers his absence can pick up where he stopped.